Henrik administers the servers for a regional library network. One machine hosts a catalogue tool that still runs on Ruby 3.1, and the developers have asked whether they can add Claude-written book summaries to it next month. Henrik needs to know if the machine is ready as it stands.

It is not. The developers plan to use the Anthropic SDK for Ruby, the `anthropic` gem that provides access to the Claude API from Ruby applications, and that SDK requires Ruby 3.2.0 or later. Ruby 3.1 falls below the minimum. Henrik has to move the catalogue tool to Ruby 3.2.0 or a newer release first. After the upgrade, the developers can add `gem "anthropic", "~> 2.25.0"` to the application's Gemfile and start building.